**Which request lists skill versions on your platform?**

The List Skill Versions call ends in `/v1/skills/$SKILL_ID/versions` on each of the four platforms below, and each example sends `anthropic-version: 2026-10-21`. The host, the path prefix and the authentication differ, so pick the form that matches where you use Claude.

If you call the Claude API directly, send your API key as a bearer token:

```bash
curl https://api.anthropic.com/v1/skills/$SKILL_ID/versions \
    -H 'anthropic-version: 2026-10-21' \
    -H "Authorization: Bearer $ANTHROPIC_API_KEY"
```

If you use Claude Platform on AWS, sign the request with SigV4 (AWS request signing, via curl's `--aws-sigv4` option) and name the workspace in a header:

```bash
curl https://aws-external-anthropic.$AWS_REGION.api.aws/v1/skills/$SKILL_ID/versions \
    -H 'anthropic-version: 2026-10-21' \
    --aws-sigv4 "aws:amz:$AWS_REGION:aws-external-anthropic" \
    --user "$AWS_ACCESS_KEY_ID:$AWS_SECRET_ACCESS_KEY" \
    -H "x-amz-security-token: $AWS_SESSION_TOKEN" \
    -H "anthropic-workspace-id: $ANTHROPIC_AWS_WORKSPACE_ID"
```

For Google Cloud (Anthropic managed), the project and workspace go into the URL, and gcloud supplies the bearer token:

```bash
curl https://claude.googleapis.com/v1/projects/$ANTHROPIC_GOOGLE_CLOUD_PROJECT/locations/global/workspaces/$ANTHROPIC_GOOGLE_CLOUD_WORKSPACE_ID/invoke/v1/skills/$SKILL_ID/versions \
    -H 'anthropic-version: 2026-10-21' \
    -H "Authorization: Bearer $(gcloud auth application-default print-access-token)"
```

On Microsoft Foundry, the resource name forms part of the host, the path begins with `/anthropic`, and the key travels in an `api-key` header:

```bash
curl https://$ANTHROPIC_FOUNDRY_RESOURCE.services.ai.azure.com/anthropic/v1/skills/$SKILL_ID/versions \
    -H 'anthropic-version: 2026-10-21' \
    -H "api-key: $ANTHROPIC_FOUNDRY_API_KEY"
```

In short, the Claude API and Google Cloud examples both use an `Authorization: Bearer` header but with different credentials, the AWS example relies on an access key pair and session token, and the Foundry example uses `api-key`.